**Checklist before uploading a marketplace zip for validation**

Confirm four things before sending a zipped plugin marketplace directory to the Plugins API for Claude Enterprise. The file is 32 MB or smaller. Its compression is DEFLATE or STORE and nothing else. The contents start at the root or sit in exactly one folder, the layout a Git host's download has. The `multipart/form-data` request carries just the named file part `archive`, with no other field. The receiving endpoint is `validate_archive`, called here from Python:

```python
client = anthropic.Anthropic()

with open("marketplace.zip", "rb") as archive:
    report = client.organization.plugin_marketplaces.validate_archive(archive=archive)

print(report.total_plugin_count)
```